**Users on flaky mobile networks lose streams mid-response all the time. What should my code do next with the Claude SDK thread helper, especially when tools are involved?**

The helper for message threads (beta) keeps the finished blocks plus any text that arrived, and its next turn sends the full conversation in a new create request. It doesn't retry by itself. If the kept part ends in tool calls, answer them in your next message.

One exception applies: when the request uses a strict tool or a JSON output format, don't run those calls and don't continue the thread. Start a new thread whose create request leaves out the response and ends with your last message. If the helper's params end with that `assistant` message, remove it from `messages` first.